An IT administrator at a design studio is connecting an AI client to Zoom's hosted tools and is unsure whether the link runs as a local process or over the network. The "APIs vs MCP Routing" guide in the partner-built Zoom plugin, from Anthropic's knowledge-work-plugins repository, addresses this under its client and transport constraints. MCP is the route through which an AI agent chooses Zoom tools according to context.

According to the guide, the Zoom remote MCP server is consumed over Streamable HTTP/SSE, and typical supported clients include Claude and VS Code MCP-capable tooling. A local stdio mode may be available depending on client setup, but remote Zoom MCP routing assumes HTTP/SSE transport. The administrator should therefore plan the remote connection around HTTP/SSE and treat stdio only as a possibility that depends on how the client is set up.